Typing `$client->` into her editor, a developer adding Claude to a library's interlibrary-loan system scrolls the suggestions for anything about agents and comes up empty at that level. She starts to suspect she installed the wrong package.

The Anthropic PHP SDK places the Claude Managed Agents resources one step down, under the client's `beta` property. Three of them matter at the start, and each has a `create` method:

- `$client->beta->environments` creates environments and returns IDs of the form `env_...`.
- `$client->beta->agents` creates agents, which hold the model, system prompt and tools.
- `$client->beta->sessions` starts sessions, the runs that refer to an existing agent.

```php
use Anthropic\Client;

$client = new Client();
$agent = $client->beta->agents->create(
    name: 'Loan Assistant',
    model: 'claude-opus-5-6',
    system: 'You summarize loan requests.',
);
```

For a class or method she has not seen, the PHP SDK repository is the place to check, because shapes from cURL or another language's SDK should not be extrapolated.